**Showing what a rollout produced**

Three months after introducing Claude Code, engineering director Yuki has to report on what it changed. So far she has a spreadsheet where developers estimate how much code and how many reviews came out of their sessions.

Three of Claude Code's OpenTelemetry metrics give her measured figures. `claude_code.lines_of_code.count` measures productivity by tracking code additions and removals, and it can be broken down by model. `claude_code.commit.count` and `claude_code.pull_request.count` show the impact on development workflows.

To collect them, her team turns on telemetry and picks a metrics exporter, where the options are `otlp`, `prometheus`, `console` and `none`:

```bash
export CLAUDE_CODE_ENABLE_TELEMETRY=1
export OTEL_METRICS_EXPORTER=prometheus
```

Yuki charts lines added and removed per model next to commit and pull request counts. Per-model breakdowns of commits can only be approximated, since one session can span multiple models.